**Intake triage: four teams ask to drop their API keys**

A platform group received four requests in one week for Workload Identity Federation (WIF), the Claude Platform feature that authenticates workloads with short-lived OpenID Connect (OIDC) tokens from an identity provider the company already runs.

| Team | Situation | Outcome |
|---|---|---|
| Search | Calls Claude Models on Google Cloud (Anthropic managed) | Redirected |
| Billing | Runs on AWS, calls the Claude API directly | Accepted, AWS tile |
| Support tools | Calls the Claude API directly, gets tokens from Okta | Accepted, **Custom OIDC** |
| Analytics | Calls the Claude API directly, requester lacks the admin role | Reassigned |

**Search** was redirected because the WIF setup steps apply to workloads that call the Claude API directly. Traffic through a cloud platform's own endpoint authenticates with that platform's credentials, which here means Google Cloud credentials.

**Billing** met the prerequisites: an OIDC-capable provider with a reachable JWKS endpoint (the public keys that verify JWT signatures) and a workload able to obtain an identity token from it. Had the workload been on an air-gapped cluster, a pasted JWKS document would have served instead. The AWS tile in the Claude Console's **Connect workload** wizard prefills the issuer URL pattern and the match fields that AWS JWTs support, as the GitHub Actions, Google Cloud, Microsoft Entra ID and Kubernetes tiles do for their providers.

**Support tools** found no Okta tile. **Custom OIDC** covers Okta, SPIFFE and any other standards-compliant provider.

**Analytics** qualified technically, but configuring federation takes the admin role in the Anthropic organization, so an admin took over the ticket.